**Q: I changed the settings of a running Bedrock Managed Agents session. Does the agent pick that up right away, and can I see who made the change?**

The change takes effect from the next turn. In the beta Managed Agents API on Amazon Bedrock, a session update that changed at least one field produces a `session.updated` event, which you can read with `GET /anthropic/v1/sessions/{session_id}/events`.

Two fields on that event tell you when and who. `processed_at` is the timestamp at which the update was applied. `sent_by` identifies the caller that made the update, and it is null when no caller was recorded, so your code has to allow for a null value.